# Recipe: a dated archive of checkpoints and events

Goal: be able to show, months from now, that the Access Transparency transparency log (beta) still contains what it contained today. The log is Anthropic's append-only, signed record of your organization's Access Transparency events. A checkpoint is its signed commitment to all entries so far. Nothing you can hold is stronger evidence than your own copy of what the log stated on a particular day.

**1. Save the checkpoint.** `--save` makes `axt-verify`, Anthropic's open-source verifier, write the checkpoint it verified, verbatim.

```bash
export ANTHROPIC_COMPLIANCE_ACCESS_KEY="<your Compliance Access Key>"
ORG=25f6429a-3293-49bf-afed-cb312911554b
axt-verify --org "$ORG" --state "/var/lib/axt-verify/$ORG.state" \
  --save "checkpoint-$(date +%F)" run
```

**2. Move the file into storage you control.** A daily archive is a reasonable rhythm.

**3. Export the events as well.** Keep the Access Transparency events you pull from the Activity Feed next to the checkpoints.

**4. Challenge the log later.** Passing an archived file with `--from FILE` obliges the log to prove it still extends that checkpoint. The consistency proof has to lead from the archived tree size to whichever checkpoint is being served at that time, and verification fails otherwise. If the archive's signing key has rotated out in the meantime, supply the file with `--from-trusted` in place of `--from`.

**5. Re-prove the events.**

```bash
axt-verify --org "$ORG" events kept-export
```

This establishes that your copies are still committed under the log's current checkpoint. It never re-reads the feed, so it cannot reveal what the feed serves today. For that, export the same range again and compare the result with the kept export, which acts as your reference.